**Q: Process drifted gradually, no single event. How does `ncr-writeup` scope that?**

As a time window. When the suspected cause is a drifting process, the `ncr-writeup` skill, which writes nonconformance reports in Anthropic's Claude for Manufacturing plugin, defines the suspect scope (what might be affected) by a start and an end in time. Each end of that window is bounded by whatever evidence you actually have, and the skill's reference adds "not by convenience." A boundary cannot be chosen just because it is tidy or keeps the count small. This differs from how the skill treats a single setup or a single material lot, where the run or the lot defines the scope.